Pre-warming, the practice of filling the Claude prompt cache with a `max_tokens: 0` request, brings nothing when traffic is continuous. Continuous here means requests arrive no further apart than the TTL, the time a cache entry stays alive. In that case the first real request warms the cache and every subsequent request hits it, so a separate warm-up call is purely an extra write.